A support-ticket triage tool on the Claude API has a results table from weeks of speed tests. The developer sorts by seconds and picks the top row, then notices that it costs more per ticket than the team agreed to pay.

Sorting comes after filtering in a measured latency search. Each row is a configuration (a model, effort and thinking setting) together with the combination of other changes it carries. A row is **eligible** only when all three conditions hold:

- It clears the quality bar.
- It holds any limit set on the second wait, the other latency measure being watched.
- It sits within the cost limit per task.

The top row fails the third test, so it can't be a result. The cost limit per task is separate from the budget for measuring. The developer picks the fastest among the eligible rows.